Two Claude Code sessions on a DevOps engineer's workstation keep replying to each other about a deploy script. One of them runs in the background, and he wants the chatter to end.

The exchange runs over cross-session messaging, in which Claude sends text between sessions (Claude Code v2.1.224 or later on macOS, Linux and WSL 2; v2.1.234 or later on native Windows). There are two ways to stop it. He can end either session; for the background session, that means attaching to it and running `/stop`. Or he can stop one session from receiving messages:

```json
{
  "crossSessionInbound": "refuse"
}
```

In `.claude/settings.local.json`, that value applies over every other source. In `.claude/settings.json` or user settings, the `--settings` flag and other sources can override it. A refusing session shows no visible change in `/status`, so he confirms it by checking the settings files that apply to that session.